**Threads, context, and the work they suit**

A multiagent session in Claude Managed Agents (beta, header `managed-agents-2026-04-01`) is organized around the session thread, a context-isolated event stream that holds one agent's conversation history. Every participating agent gets a thread of its own. The environment, by contrast, is common: all agents use one sandbox, one filesystem, and the same vault credentials.

One thread has a special role. The primary thread is the session-level event stream, and the agent that the session runs reports its activity there. Other threads are spawned at runtime whenever that agent delegates, and a workflow run (a background program that runs many agents) creates threads as well.

A subagent's thread persists after its report arrives. If the session's agent later sends a follow-up to the same subagent, the subagent still has everything from its earlier turns. Threads of a workflow run differ here, since the agent can't send them follow-up messages.

This structure fits complex tasks that span a variety of surfaces, or that break into several well-scoped tasks serving one overall goal. Three patterns work well:

1. **Parallelization** fans out independent subtasks at the same time, such as searching multiple sources or analyzing separate files, and the agent synthesizes the results.
2. **Specialization** routes work to agents whose system prompts and tools focus on one domain, a security agent or a documentation agent for example, instead of loading every capability onto a single agent.
3. **Escalation** consults a more capable agent or model for a subset of complex subtasks. When the thing to consult is a model, the session gets an advisor, which is not available on Amazon Bedrock.